# On-call card: `external_storage.failed`

Use this card when the alert fires for a customer-owned storage bucket. The event comes from organization webhooks, a beta feature of the Claude API.

**What the alert tells you.** A bucket failed Anthropic's once-a-day check, usually about 15 minutes before the event arrived. The underlying change could be a day old or more. You won't get a reminder, because later checks don't send the event again while the bucket keeps failing.

**What you need.** Have an Admin API key or an `org:admin` token ready. Send `anthropic-beta: efs-2026-10-01` on both requests below.

1. **Confirm that the handler returned `2xx`.** The lookup comes after that response.
2. **Fetch the bucket.** Copy the `estrg_` value from the event's `data.id`:

   ```http
   GET /v1/organizations/external_storage/estrg_01SDCCSbTxrXDpWc1phhtcfK
   anthropic-beta: efs-2026-10-01
   ```

3. **If `status.healthy` is `false`, notify the Anthropic account team now.** Sealed Safety Data that doesn't reach the bucket might be lost. Send one notice for each failure, not one for each recheck.
4. **Find the affected workspaces.** The event doesn't name them. List workspaces with `include_default=true`, and match the bucket's ID against the `external_storage_id` fields under `inference_data_privacy`.
5. **Work on the fix.**
6. **Schedule the recheck.** Get the bucket again about a day after `status.last_checked_at`. If `status.healthy` hasn't changed from `false`, go back to step 5 and recheck again afterward.

**For the handoff note.** Record the bucket ID, the workspaces found in step 4, and the recheck time. `external_storage.recovered` usually follows within minutes of the next daily check that passes, but it might not arrive. When it does, handle it the same way: return `2xx`, then get the bucket.